**Worked example: a migration and a health check with the CockroachDB plugin for Claude Code**

Suppose an engineer is onboarding onto CockroachDB and wants to do the database work from Claude Code. The CockroachDB plugin in the Claude plugin marketplace fits this case, because it links Claude Code directly to CockroachDB clusters for schema exploration, SQL writing, query debugging and cluster management.

The engineer begins with installation:

```
claude plugin install cockroachdb
```

Connection settings come next, and they are supplied as environment variables. Five are set:

```
COCKROACHDB_HOST
COCKROACHDB_PORT
COCKROACHDB_USER
COCKROACHDB_PASSWORD
COCKROACHDB_DATABASE
```

For the migration itself, the relevant group of the plugin's structured skills is onboarding and migrations. That domain covers MOLT fetch, replicator and verify.

Later, the engineer wants a thorough look at the cluster. The plugin's listing recommends its DBA (database administrator) agent for autonomous deep-dive diagnostics, so the engineer gives the agent one of the listing's example prompts:

> "Check my cluster health and recommend improvements"

If a single query then turns out to run slowly, the listing's other example prompt for the DBA agent applies:

> "Diagnose why this query is slow"

The example touches three parts of the plugin in order. Setup takes one install command and five environment variables, migration draws on the skills for MOLT fetch, replicator and verify, and deep diagnostics go to the DBA agent.